An editor at a trade magazine must decide who answers for an error when a draft came partly from an AI model. Audience Strategies, which uses Claude to produce the annual "State of Electronic Music" report, has a rule for this called the "CEO method." The letters stand for Check, Edit, and Own, and the team applies all three steps to every piece of AI-generated content. The third step places responsibility on the people who publish. Founder David Boyle put it this way in Anthropic's case study: "We stand by everything in the report. If there's a mistake, that's on us, not on AI." The method sits alongside a workflow in which Claude summarizes interview transcripts, categorizes insights, extracts quotes and identifies themes.